# How Claude Code Action authenticates with Claude

Claude Code Action, published in the GitHub repository anthropics/claude-code-action, is a general-purpose Claude Code action for GitHub pull requests and issues that can answer questions and implement code changes. To do that work it has to authenticate with Claude, and it offers four methods:

1. The direct Anthropic API, which is the default
2. Amazon Bedrock with OIDC authentication
3. Google Vertex AI with OIDC authentication
4. Microsoft Foundry with OIDC authentication

In the documented example of the default method, the workflow step that runs `anthropics/claude-code-action@v1` passes an API key, read from a secret, through the `anthropic_api_key` input:

```yaml
# For direct Anthropic API (default)
- uses: anthropics/claude-code-action@v1
  with:
    anthropic_api_key: ${{ secrets.ANTHROPIC_API_KEY }}
    # ... other inputs
```

The other three methods reach Claude through a cloud provider, and they share one rule. Bedrock, Vertex AI and Microsoft Foundry use OIDC (OpenID Connect) authentication exclusively, so a workflow that targets any of them has to authenticate with OIDC.

That rule affects the workflow's permissions. A GitHub workflow that runs Claude Code Action against AWS Bedrock, GCP Vertex AI or Microsoft Foundry with OIDC must grant `id-token: write`, which OIDC requires:

```yaml
permissions:
  id-token: write # Required for OIDC
```

The four methods therefore fall into two groups. One is the default route to the Anthropic API, shown with `ANTHROPIC_API_KEY` supplied as a secret. The other is the set of three cloud routes, each of which relies on OIDC and on the `id-token: write` permission.